Sofia, a growth lead at a shoe retailer, proposes serving two wordings of the assistant's instructions at random per request, and switching a new skill on at noon without a release. The commerce-prompt-caching skill in Anthropic's commerce-builder plugin lists both as breaking a cache hit. A prompt variant chosen per request instead of per deployment breaks it. Toggling a `(prompt)` field (a config value rendered into the static system text or tool list), a skill or an extension on a running deployment also breaks it, and each such change is a redeploy. So each wording should be fixed for a whole deployment, and the skill should ship in a redeploy. The skill adds one more trap for a trimmed-down variant: a prefix under the model's minimum cacheable length writes nothing to cache.